Marisol runs a small bakery and does nearly all of her planning on her phone, standing at the counter between batches. She chats with Claude about supplier emails and seasonal menus, and she has decided to move to a paid plan. She keeps putting it off, though, because she assumes she will have to sit down at the office computer to subscribe.

The wait is unnecessary. The Claude Pro plan can be bought from within the Claude app for iOS, and the sign-up is completed as an in-app purchase, meaning a payment made inside the app itself. Marisol opens the side menu, goes to Settings through the control at the bottom left, taps "Upgrade" on the "Get more Claude" card, and then taps "Get Pro plan." The payment instructions that follow let her finish the purchase on her phone.